`.addMcpServer(...)` puts an MCP server on a Claude API request built with the Anthropic Java SDK. It is one of two builder calls that the MCP connector needs. The companion call adds a toolset whose `mcpServerName` names that server.

```java
.addMcpServer(...)
.addTool(BetaMcpToolset.builder().mcpServerName(...).build())
```

Because the MCP connector is in beta, both calls go on a request sent through `client.beta().messages()`, using the beta `MessageCreateParams`.